Halfway through a long support chat, an online shop's refund policy changes. The developer wants the new rule to bind as firmly as the system prompt, and worries that anything added lower in the transcript will count for less. Rewriting the prompt, though, would cost the reasoning built so far.

The Claude API accepts `role: "system"` messages in the middle of a conversation, and they carry system-prompt authority. On models with preserved thinking, such as Claude Haiku 5.5, each `thinking` block is checked against everything sent before it. An appended system message invalidates no earlier block and joins the record that later blocks are checked against.

```json
{"role": "system", "content": "Refund window is now 45 days (was 30)."}
```

Place it after a user message, or after an assistant message ending in a server-tool result. Save it with the transcript and replay it unchanged on later requests.